**Looking at baseline results before round 1**

There is no need to finish a round before inspecting eval output for a Claude-powered app. A flow directory, the folder where a hill-climbing effort keeps its runs, can be rendered when it contains nothing but `baseline/`, and even before `_state.json` has been written. With only one variant there is nothing to compare, so the full viewer leaves out Summary until another variant arrives and offers Evals and Transcripts alone. The tool for this is the report builder, full or lite.